The workflow of reg-gap-analysis, a skill in the privacy-legal plugin of Anthropic's claude-for-legal repository, runs in five steps:

1. Scope the regulation.
2. Extract requirements.
3. Diff against current state.
4. Prioritize.
5. Write the remediation plan.

At the end, the skill tells Claude to save a dated document. This applies whatever the outcome: the skill states that even a "no gaps" result gets documented.